**Q: Two questions about the Claude API landed in my inbox: "where does our data live?" and "how long is it kept?" Does one setting cover both?**

They map to two different topics for a Claude Console organization.

"Where does our data live?" is data residency. It sets two locations: where inference runs, meaning where Claude processes your requests, and where data is stored.

"How long is it kept?" is data retention, which is the length of time that Anthropic keeps data. Zero data retention falls under this topic.

Answer each question from its own topic, because residency concerns place and retention concerns time.